During code review at a public transit app, a pull request adds placement rules for agent pods, typed from memory. The reviewer wants the exact keys and values to compare against, because the rules have to agree with how the reserved nodes were marked.

The `runc` RuntimeClass for self-hosted Claude Managed Agents, used on nodes that can run neither gVisor nor Kata, carries this `scheduling` block:

```yaml
scheduling:
  nodeSelector:
    cma.anthropic.com/sandbox-node: "true"
  tolerations:
    - key: cma.anthropic.com/sandbox-node
      operator: Equal
      value: "true"
      effect: NoSchedule
```

The `nodeSelector` matches the node label `cma.anthropic.com/sandbox-node=true`. The single toleration, with `operator: Equal`, `value: "true"` and `effect: NoSchedule`, matches the taint `cma.anthropic.com/sandbox-node=true:NoSchedule` that keeps other pods off those nodes. The reviewer should reject any version that removes the block, because sandboxes can then run beside other workloads.